Knowing `admin`, `schemars`, `test-util`, `native-tls`, `opentelemetry-0_33` and the five cloud platform features still leaves part of the picture missing, because Anthropic's Rust SDK (beta) has other Cargo features too. A developer who wants the remaining names before running `cargo add anthropic --features <feature>` looks them up in the crate's reference, which lives on docs.rs at https://docs.rs/anthropic.